**Q: Production EKS is already federated with the Claude API. Adding staging now: reuse that issuer? If not, what do I enter?**

Register another one. In Workload Identity Federation you typically create one federation issuer (`fdis_...`) per environment, so a production EKS cluster, a staging cluster, and GitHub Actions are three separate issuers.

An issuer has two settings. The **issuer URL** must be the exact `iss` claim value in the provider's JWTs, so take it from a staging token. For an EKS cluster it looks like `https://oidc.eks.us-west-2.amazonaws.com/id/EXAMPLE`, and for GitHub Actions it is `https://token.actions.githubusercontent.com`. The **JWKS source** tells Anthropic how to get the public keys that verify the JWT signatures.